`AudioCapture::OnMixedAudio`, in the Zoom plugin's Raw Audio Capture example for the Zoom Video SDK on Windows, logs and stores the sample rate and channel count on the first callback. It increments `m_sampleCount` once per callback and logs progress every 500 callbacks. The `AudioCapture` destructor locks the mutex, closes the file, and prints the count, sample rate and channels.

```cpp
if (m_sampleCount == 0) {
    std::cout << "Audio format: " << sampleRate << " Hz, " 
              << channels << " channel(s)" << std::endl;
    m_sampleRate = sampleRate;
    m_channels = channels;
}
```

```cpp
m_sampleCount++;

// Log progress
if (m_sampleCount % 500 == 0) {
    std::cout << "Audio samples: " << m_sampleCount << std::endl;
}
```